**`--remote-control-session-name-prefix` in Claude Code**

`--remote-control-session-name-prefix` is a Claude Code flag that overrides the default prefix in Remote Control session names. Version 2.1.92 changed that default to the hostname of the user's machine. The changelog's example is `myhost-graceful-unicorn`, where `myhost` stands for the hostname at the start of the session name.